**I've got Claude Code running in two other terminal tabs, and one of them spun up subagents. None of it shows in `claude agents`. Bug?**

That's expected behavior. Agent view, the research-preview screen behind `claude agents`, lists background sessions. An interactive session open in another terminal only joins the list once you background it: run `/bg` inside it, or press `←` on an empty prompt, which backgrounds the session and opens agent view in one step. In a fresh session with no messages, `/bg` asks you to send a message first.

The subagents won't get rows of their own even after that. Agent view doesn't list the subagents or teammates a session spawns as separate rows.